**Do I always need a marketplace to get a Claude Code plugin into use?**

No. A marketplace (a catalog of plugins defined by `.claude-plugin/marketplace.json`) suits a team or organization that should keep receiving your updates. Three common situations call for something else:

- **A few people need one plugin.** Send them the plugin's directory, or a `.zip` of that directory.
- **You want anyone to be able to get it.** Submit the plugin to Anthropic's directory.
- **It's only for you.** Load it with `--plugin-dir`, or save it in your skills directory.

When your case matches one of these, you can skip writing `marketplace.json` altogether.